Gabriela runs a small translation bureau, and her developer is setting up an assistant that works with long online articles and product manuals. They want the words on the page in readable form, without a tree of buttons and links.

The `get_page_text` action in the browser toolset of the Claude platform's beta Messages API fits that need. It returns the page's visible text content as plain text and prioritizes article content. It is suited to articles, documentation and other text-heavy pages, which describes the bureau's material. By comparison, `read_page` returns a structured accessibility tree with element references.

A call on the active tab, with an example `id`:

```json
{
  "type": "tool_use",
  "id": "call_3",
  "name": "get_page_text",
  "toolset_name": "browser",
  "input": {}
}
```

Adding the optional `tab_id` to `input` points the action at a different tab.